A Tunnels API key that was used to install a research preview MCP tunnel in Claude Enterprise should be revoked before migration begins, and again after every later use of such a key. An Owner or Primary Owner does this in **Organization settings > Tunnels** by clicking **Manage keys** under **Tunnels API**. Revocation matters because Helm writes the key into its release history Secrets, from which it can be recovered until it is revoked.